**Troubleshooting: workspace coverage changed after updating a telemetry destination**

A telemetry destination in the Claude API is an organization's registered OpenTelemetry endpoint. Its `workspaces` setting has a `type` (`all`, `include` or `exclude`) and, for the last two, a list of IDs in `workspace_ids`. Most surprises after an update come from how that list is handled.

**Workspaces vanished from the list after you added one.** On update, `workspace_ids` replaces the entire list and does not merge with it. Send every ID that should remain, along with the new one. A workspace that stays on the list keeps its entry and its `created_at`. Sending an empty array clears the list. To leave the list untouched, omit `workspace_ids` and keep the same type.

**The destination covers nothing after a switch to `include`.** When the type changes and `workspace_ids` is missing, the new list starts empty. An empty `include` list covers no workspace until one is added.

**The destination covers everything after a switch to `exclude`.** The cause is the same. The type changed without `workspace_ids`, so the exclusion list is empty and every workspace is covered.

**The old list is gone after a period on `all`.** An update that sets `type: "all"` empties the destination's workspace list. Send the IDs again when you return to `include` or `exclude`.

**An archived workspace can't be put on the list.** The Claude API doesn't let you add an archived workspace. An update can keep one that is already listed, so include its ID in the replacement array if you want it to stay.